**Verify first, then mark it done**

Suppose an agent has written all the code for an export feature but has not yet confirmed from end to end that it works. That feature stays unmarked, and the agent stays on it, since work proceeds one feature at a time. Only a successful end-to-end verification changes its status to complete. The payoff is a progress log that later sessions can rely on as accurate. This is the key principle of the multisession software development pattern built on Claude's memory tool.